A script's tool call in Code Mode is no longer refused just because a PreToolUse hook errored, as of Claude Code 2.1.329. That brought Code Mode in line with behavior outside it. Anyone relying on a command, HTTP or MCP tool hook that must refuse has to ask for blocking explicitly by putting this on the hook:

```json
"onFailure": "block"
```